**Is there a Claude plugin for Mergify, and who actually builds it?**

There is. The Claude marketplace lists a plugin called Mergify, and the listing names Mergify itself as its maker. What the plugin supplies is a set of skills for the Mergify CLI, which is Mergify's command-line interface. The purpose of those skills is to let you manage Mergify directly from the terminal. The listing's one-line summary reads: "Mergify CLI: manage merge queues, stacked PRs, Test Insights, merge protections, and config from the terminal."